**Common ADF nodes and marks**

Atlassian Document Format (ADF), the JSON tree behind Jira Cloud descriptions and comments, has block nodes and inline marks. The jira-api skill in Anthropic's claude-tag-plugins repository names these common blocks: `paragraph`, `heading` (attrs `{level:1..6}`), `bulletList`, `orderedList`, `listItem`, `codeBlock`, `blockquote`, `rule`, `table`/`tableRow`/`tableCell`, `mediaSingle` and `panel`. A panel's `panelType` is `info`, `note`, `warning`, `error` or `success`. The marks it lists are `strong`, `em`, `code`, `strike`, `underline`, `link` and `textColor`. A code block can declare its language:

```json
{"type": "codeBlock", "attrs": {"language": "python"}, "content": [{"type": "text", "text": "print(1)"}]}
```